**Q: Is there a plugin that lets Claude actually understand my Swift code, like jumping to where something is defined?**

Yes. Swift LSP is a plugin in the Claude marketplace that gives Claude real-time Swift code intelligence. It works through SourceKit-LSP, and its listing names four capabilities: instant diagnostics, go-to-definition, find references and type info. Go-to-definition is the jump you describe, taking Claude from a use of a symbol to the place where it is declared. Find references goes the other way and locates where a symbol is used. Diagnostics surface errors in the code, and type info tells Claude what type something has. The Swift LSP marketplace page has an "Add to Claude" button.